A product manager for a self-hosted file-sharing server asks an engineer a simple question: if two settings contradict each other, why not have the server adjust one of them at startup and carry on, instead of refusing to start?

The Configuration Interaction Audit, stage 3 of the attack-surface-analysis skill in the Claude Security plugin for Claude Code, takes the opposite side. When Claude designs a fix for an inconsistent combination of runtime options, the audit tells it to prefer rejection over silent correction. Its reason is that "a silently corrected configuration is itself a surprise to the operator." The administrator would believe one set of values is in force while the program runs another. The preferred fix therefore stops at configuration load with a clear error.